`input_tokens` is the only trigger type that threshold compaction supports. In this beta Claude Messages API feature, the `trigger` object says when older context gets summarized, and its `type` must be `input_tokens`, with `value` giving the count (50,000 or more). The edit sits in `context_management.edits`, and the request carries the beta header `compact-2026-01-12`, as in this Python SDK call:

```python
client = anthropic.Anthropic()
response = client.beta.messages.create(
    betas=["compact-2026-01-12"],
    model="claude-opus-5-6",
    max_tokens=16000,
    messages=[{"role": "user", "content": "Help me build a website"}],
    context_management={
        "edits": [
            {
                "type": "compact_20260112",
                "trigger": {"type": "input_tokens", "value": 150000},
            }
        ]
    },
)
```